**Q: Should every one of our Claude Opus 5.6 system prompts include the instruction to never leave points out and let the body run long? More detail sounds harmless.**

No, leave it out by default. That text tells the model not to set a word, page or item target and not to shorten work by omitting points. In Anthropic's testing with Claude Opus 5.6, it made legal work more complete, which is its purpose. The price was real: responses on legal and research tasks grew 25–35 percent longer and cost 15–25 percent more. Add it to the specific prompts where you have seen the model's writing come out too terse for the job.